Two Mythos versions (Claude Mythos 5.2 and 5.1), three Fable versions (Claude Fable 5.2, 5.1, and 5), four Opus versions (Claude Opus 5.6, 5.5, 5, and 4.8), three Sonnet versions (Claude Sonnet 5.6, 5.5, and 5), and Claude Haiku 5.5 add up to 13 models. Each can be paired with `browser_toolset_20260801`, the browser use tool's entry in a Messages API request, on Amazon Bedrock (bedrock-runtime).